Reading a plugin marketplace in a child organization, when the key was created in a different organization, is possible in the Anthropic Terraform provider under one condition: the key is a `read:org_audit` or `read:compliance_org_data` key created for all of the parent organization's linked organizations. The child can be identified in two forms, a UUID or an ID prefixed `org_`, and a 400 comes back for a value that is neither. That identifier is passed as `organization_id` on `anthropic_beta_plugin_marketplace`.

```hcl
data "anthropic_beta_plugin_marketplace" "child" {
  organization_id = "org_..." # or the child organization's UUID
  marketplace_id  = "marketplace_..."
}
```